"I have the code, but I've never rented a server and I don't know what Docker is." Tomás, a biology graduate student, wrote a small web tool for identifying local birds and wants his lab mates to use it online.

According to its listing in the Claude marketplace, the Ample Computer plugin removes the steps he is worried about. Ample Computer is website and app hosting that Claude runs for the user, and there are two ways to begin: tell Claude what you want to build, or share code that already exists. Tomás would take the second route. Claude then deploys the code and publishes it online with a live web link. The listing states that the user doesn't need to set up servers, Docker or a cloud dashboard, so his part is handing over the code and passing the link along.